A finance manager at a textile mill browses the tools that appeared after her company linked Claude to its Infor M3 ERP system. Several of them plainly alter data, and she asks which changes are possible and whether Claude's skills use them.

The Claude for Manufacturing plugin's ERP connector file acknowledges that the M3 server exposes write transactions. They can:

- add, change and delete customer orders
- create, hold, split, reschedule and delete work orders
- approve and change purchase orders
- change item prices
- confirm pick lists
- release orders

The file says that none of them is ever called by the plugin's skills. Skills are limited to the M3 transactions in the file's record-by-record table, and approval from a user does not alter that limit. A request for one of these writes gets a draft for a person to enter in M3.